`request_counts` is the field of a `MessageBatch` object in the Claude Message Batches API that specifies how many requests were canceled, under its `canceled` key. In this example, 10 requests were canceled:

```json
"request_counts": {
  "canceled": 10,
  "errored": 30,
  "expired": 10,
  "processing": 100,
  "succeeded": 50
}
```

The value is a total and does not identify the requests. Determining which requests were canceled means checking the individual results within the batch.